**Q: I think I found a bug in the Claude Compliance API. Some `parent_organization_centralized_management_organization_updated` events come back with no `set_changed_at`. Shouldn't every event have its timestamp?**

That isn't a bug, and `set_changed_at` isn't the event's own timestamp. On this activity type in `GET /v1/compliance/activities`, the field identifies which version of the proposed administrators the organization's approval, withdrawal or inclusion applied to. The version is expressed as a date-time. Reminder events leave it out, so the events you noticed may simply be reminders to the organization's administrators. The field is optional and nullable, so your parser should accept both a missing value and `null`. The activity has a separate `created_at` field, which is also optional.